Volunteers at a food bank use a small app that turns handwritten-style donation notes, typed in by staff, into tidy inventory entries. Each entry takes longer and costs more than such a simple job deserves, and the developer has been trimming words from the prompt to compensate.

On Claude Fable 5.1 the control to reach for is effort, the primary way to trade intelligence against latency and cost. The default level is `high`. Test `medium` and `low` against a set of notes with known correct entries, and step down wherever quality holds. At `medium`, results roughly match Claude Fable 5 at lower cost, which is a useful reference if the app ran well on that model. One caution applies at `low`: Claude Fable 5.1 calls search and retrieval tools less often there, which matters if entries depend on a product lookup.